Design reviews at Marcus's agency wander. One person talks about button colors, another about fonts, and nobody checks whether the text is readable. As creative lead, he wants a fixed sequence that covers the ground every time.

The design-critique skill, from the Design plugin in Anthropic's anthropics/knowledge-work-plugins repository, gives Claude a critique framework with five numbered dimensions. First Impression comes first and is limited to 2 seconds of looking. Usability is second and asks whether the user can accomplish their goal. Visual Hierarchy, third, looks at reading order and emphasis. Consistency, fourth, checks the design against the design system and against itself. Accessibility closes the list with checks such as color contrast ratios and touch target sizes.

Marcus can run `/design-critique` on a client mockup to get structured feedback across these dimensions, in which readability has its own place under Accessibility.